Keeping the database off public addresses is part of the Google Cloud example of Claude apps gateway, and as a result the gateway's Cloud Run or GKE runtime has to sit on, or be routed into, the database's VPC. The connection URL is `postgres://gateway:<password>@<private-ip>:5432/claude_gateway?sslmode=require`. The Cloud SQL instance uses `POSTGRES_16`, `--edition=enterprise`, `--tier=db-g1-small`, and `--no-assign-ip`. Its private placement comes from a one-time-per-VPC setup called Private Services Access:

```bash
gcloud compute addresses create "google-managed-services-${VPC}" \
  --global --purpose=VPC_PEERING --prefix-length=16 --network="$VPC"
gcloud services vpc-peerings connect \
  --service=servicenetworking.googleapis.com \
  --ranges="google-managed-services-${VPC}" --network="$VPC"
```